Real users never send "warmup", so a cache entry keyed to that placeholder message is useless to the requests that come after it. This is what happens when a `max_tokens: 0` pre-warm call to the Claude Messages API relies on automatic caching: the single top-level `cache_control` field targets the last block, and the last block is the placeholder. The entry has to end at the last block shared with the follow-up request, usually the system prompt or tool definitions, which calls for an explicit `cache_control` breakpoint on that block.